An `allowed_callers` array that lists only a code execution caller, with `"direct"` left out, guides Claude to call the tool only from within code execution:

```json
"allowed_callers": ["code_execution_20260120"]
```

This is part of programmatic tool calling in the Claude API. To learn who made a particular call, read the response's `tool_use` block, which includes a `caller` field identifying the caller of the tool.